After a polished demonstration using a fictional company, the marketing team at a travel operator applauded and changed nothing. Their vice president says that nobody saw how it applied to campaign briefs.

The follow-up for Claude Cowork, the Claude product that turns delegated tasks into finished work, is department-level enablement. These are customized sessions with executive sponsors, focused on workflows relevant to each team. Each session should center on a real task from the team's actual work, not a demo walkthrough.

Here the vice president sponsors the session, and the team works on next month's actual brief. They should also be equipped with ready-to-customize workflow templates and with the skills and plugins relevant to their function. Skills are instruction sets that Claude loads dynamically for specialized tasks; plugins bundle skills, connectors and subagents together.